**Q: I'm new to Claude Desktop on 3P. Can I put a file into Google Drive myself instead of asking Claude to do it?**

Look at the file's card: its **Google Drive** button uploads the file to Google Drive. The exception is when your administrator has blocked the `create_file` tool on the Drive server.

That server is an entry in `managedMcpServers`, the MCP connectors deployed to your device. Each entry can carry a `toolPolicy` that sets tools to `allow`, `ask`, or `blocked`. With this setting in the Drive server's entry, you can't upload with the button:

```json
"toolPolicy": { "create_file": "blocked" }
```